**How do I walk a paginated list one page at a time in the Anthropic C# SDK and control when the next request happens?**

Work with three members of the page object. The `Items` property holds the current page's results, the `HasNext()` method reports whether another page exists, and `Next()` fetches it. This loop goes through message batches from the Claude API with an `AnthropicClient` named `client`:

```csharp
var page = await client.Messages.Batches.List();
while (true)
{
    foreach (var item in page.Items)
    {
        Console.WriteLine(item);
    }
    if (!page.HasNext())
    {
        break;
    }
    page = await page.Next();
}
```

The loop ends when `HasNext()` returns false. `Next()` must be awaited, and its result replaces `page`. If you don't need page-level control, `page.Paginate()` iterates item by item across all pages instead.